For prompt caching on what a TypeScript tool returns, the work happens inside `for await (const message of runner)`, where `runner` comes from `client.beta.messages.toolRunner(...)`, the Claude API's beta tool runner. A turn that did not stop for tool use yields `null`, and string content has no blocks to tag, so the guard rules out both. Each remaining block with `type` `"tool_result"` then gets its `cache_control` field set directly, and the runner appends the mutated response that `generateToolResponse()` supplied.

```typescript
for await (const message of runner) {
  const toolResultMessage =
    message.stop_reason === "tool_use" ? await runner.generateToolResponse() : null;

  if (toolResultMessage && typeof toolResultMessage.content !== "string") {
    for (const block of toolResultMessage.content) {
      if (block.type === "tool_result") {
        block.cache_control = { type: "ephemeral" };
      }
    }
  }

  console.log(message.content);
}
```